**TLS client certificates for managed MCP servers**

A TLS client certificate (mutual TLS) is one way to authenticate to a remote server in `managedMcpServers` in Claude Desktop on 3P. When the server requires one, Claude Desktop presents the first matching certificate from the operating system's certificate store. Have the server reject the TLS handshake or answer HTTP 403 when no certificate is presented. If the server accepts the connection without a certificate, tool calls reach it without one.